**Q: I figured every Claude Science change would come through the Claude Compliance API as one generic update. How do I separate memory changes from connector or skill changes?**

Each of those settings has its own update type, so the `type` field separates them for you. In a `ClaudeOrganizationSettingsUpdated` activity from `GET /v1/compliance/activities`, the `updates` array uses these types for the standalone Claude Science desktop app:

- `claude_science_memory_enabled` records a change to the app's memory setting.
- `claude_science_custom_connectors_enabled` records a change to its custom connectors setting.
- `claude_science_custom_skills_enabled` records a change to its custom skills setting.

All three describe changes made for the organization, and each carries a `current_value` and a `previous_value` that are a boolean or null.